For Zendesk chats, the relevant tool names in Claude are `C_zendesk-public-api_get_chat` and `C_zendesk-public-api_list_chats`. For Talk, they are `C_zendesk-public-api_get_talk_account_overview` and `C_zendesk-public-api_get_talk_current_queue_activity`. The four share the prefix `C_zendesk-public-api_`, and they come from the Zendesk MCP Bridge plugin in the Claude marketplace, which works with the user's existing Zendesk account and permissions and requires enrollment in the Zendesk Bridge Open EAP.